**Q: I took the first Claude Code workshop from Anthropic and liked it. What changes in the second one? Is it just more of the same?**

The scope changes. Claude Code, Level 1 takes one ticket to a reviewed pull request. In Claude Code, Level 2, you hand Claude Code a whole project, and the project is one of your own. That shift from a single change to a full project is the point of the Level 2 title, "From One Change to Whole Projects." Help is available during the session too: Claude Code experts are on the call to answer questions and unblock you.